**Q: What's the `signature` on a thinking block? Can I decode it, or drop it when I send the conversation back?**

Do neither. In a Claude Messages API response, a block with `type: "thinking"` holds the text of Claude's thinking process in its `thinking` field. The `signature` string beside it is used to verify that Claude generated the block when you pass it back to the API. It is opaque and should not be interpreted or parsed.

When you use tools with extended thinking, passing thinking blocks back to the API is required. Send each block exactly as you received it, with `signature` intact. Keep the original block from the response instead of trimming, editing or rebuilding it.